A 429 response with a `retry-after` header can come from a workspace limit, even though self-set spend limits on the Claude API normally return HTTP 400 `invalid_request_error`. This can happen when the requests are Claude Code requests and they exceed the limit on their workspace. The difference arises because limits on the Claude Code workspace go through a separate check.